A platform engineer at an insurance company is preparing a Claude Desktop rollout. He wants Anthropic support to be able to pick out his company's events when he later reports a problem.

In Claude Desktop on 3P (third-party deployments), the managed configuration key `deploymentOrganizationUuid`, named "Organization UUID" in the app, does this job. It is a string, supported since version 1.2581.0. The engineer generates a UUID himself and sets it as the key's value. The UUID tags telemetry so that Anthropic support can find the organization's events, and users' local data is stored under it.

The value identifies the deployment but grants nothing, since it is not used for authentication. An organization that deploys through the Admin Console can skip the step, because the Admin Console sets the key automatically.